**Where does the helper's ID go?**

Lucía writes Python for an online shop's backend. After a first run with the Claude Agent SDK she holds two values, a session ID and the ID of the helper that cataloged her endpoints. She found the option for the session ID but is still hunting for a place to put the other one.

The agent ID goes in the prompt text. To resume a subagent, meaning a separate agent instance that continues with its full history, the second query names the agent in the prompt and resumes the session through `resume`:

```python
async for message in query(
    prompt=f"Resume agent {agent_id} and list the top 3 most complex endpoints",
    options=ClaudeAgentOptions(
        allowed_tools=["Read", "Grep", "Glob", "Agent"], agents=AGENTS, resume=session_id
    ),
):
    if hasattr(message, "result"):
        print(message.result)
```

`AGENTS` is the same dictionary of custom agent definitions that she passed to the first query.